**Q: `sources.enabled.slack_workspace.slack_workspace_id` has "slack" all over its name, so it must be the `T…` ID that Slack assigns. Correct?**

It is not. In the Anthropic Terraform provider's `anthropic_beta_claude_tag_slack_workspace` data source, `sources.enabled` names the settings level that decides whether Claude is on. Its `slack_workspace` member holds `slack_workspace_id`, a read-only string with the workspace's identifier starting with `slws_`. That is the same prefix as the data source's top-level `id`.

Slack's own identifier, which starts with `T` as in `T0123ABCD`, is in `slack.workspace_id`. The name `slack_workspace_id` also appears in the optional `find_one_by` block, where it means something else: there it takes Slack's identifier, as in `slack.workspace_id`, and not the workspace's `id`.